Arm 3's zero target covers one kind of entry only. In the three-arm protocol for Claude API preserved-thinking migrations, Arm 3 is the fixed harness run with `drop_block`, and its goal is no `prefix_binding_mismatch` entries, the ones tied to a changed conversation prefix. Preserved thinking also has a separate model check, which decides whether the current model can read a `thinking` block at all and matters when models switch mid-conversation. Entries from that model check go in their own count and are not added to the mismatch total.